Two dates explain why an extra field set to `null` shows up in Claude API responses. From September 18, 2026, it appeared whenever the request sent the `cache-diagnosis-2026-04-07` beta header. From September 23, 2026, it appeared in all responses from `POST /v1/messages`. Earlier, the API had left the field out if the request had not included the matching object, and `null` now marks that case. Both the request object and the response field are named `diagnostics`, and they belong to cache diagnostics.